A lawyer who keeps several separate pieces of work going at once asks for a board consent on one of them. She wants to know where the draft will be saved and whether Claude will look at her other files.

With matter workspaces enabled, the written-consent skill in the corporate-legal plugin (anthropics/claude-for-legal) tells Claude to load the active matter's `matter.md`, which supplies matter-specific context and overrides. Outputs go to that matter's folder:

```
~/.claude/plugins/config/claude-for-legal/corporate-legal/matters/<matter-slug>/
```

On her second question, the instruction is never to read another matter's files unless `Cross-matter context` is `on`. None of this applies when `Enabled` under `## Matter workspaces` is `✗`, the default for in-house users, since Claude then works from practice-level context.